**My Google key file is already JSON, so I figured I'd paste it straight into the `key` field as a nested object when adding a Claude Tag credential. Is that right?**

No, it has to be a string. The Claude Tag API, in beta for organizations on a Claude Enterprise plan, expects both `key` (used by the `gcp_service_account_key` type) and `private_key` (used by `oauth2_jwt_bearer`) as JSON strings. When your curl request reads its body from a shell heredoc with `-d @- <<EOF`, let `jq` convert the file by putting this line inside the `auth` object:

```bash
"key": $(jq -Rs . key.json)
```

The shell replaces that command with the text of `key.json` as a single JSON string.